# Design note: storing rows from the legacy cost report

This note defines a table for data from `GET /v1/organizations/analytics/cost_report`, the legacy Claude Enterprise cost endpoint (Claude Enterprise plan, `read:analytics` key). It serves an existing integration; new ones should use `GET /v1/organizations/analytics/cost`.

**Grain.** The response's `data` array lists time buckets, each made of `starting_at`, `ending_at` and a `results` array. We store one record per cost row in `results` and copy both bucket timestamps onto it.

**Money.** `amount` and `list_amount` arrive as JSON strings holding fractional cents, so the loader parses them instead of expecting numbers. `currency` is currently always `"USD"`.

**Request count.** The `requests` column is a nullable number, because the API returns null whenever `group_by` includes `cost_type` or `token_type`.

**Dimensions.** These are nullable text columns, filled only for the dimensions named in `group_by[]`.

| Column | Example value |
|---|---|
| `model` | `claude-opus-5-5` |
| `product` | `chat` |
| `context_window` | `0-200k` |
| `cost_type` | `code_execution` |
| `inference_geo` | `global` |
| `speed` | `fast` |
| `claude_tag_category` | `dm` |
| `token_type` | `cache_creation.ephemeral_1h_input_tokens` |

**Identifiers.**

| Column | Example value |
|---|---|
| `organization_id` | `org_013FP9SaFPBg7Kw7fetjn6cF` |
| `rbac_group_id` | `rbac_group_012rppKaSVsmTo6NqRDXQXNF` |
| `claude_tag_user_id` | `U0123ABCDEF` |
| `slack_channel_id` | `C0123ABCDEF` |

`organization_id` comes from the top level of the response, not from the row. `claude_tag_user_id` belongs to Claude Tag (Claude in Slack) and is a Slack user ID, so it must not be joined to claude.ai user IDs. `rbac_group_id` names a team. A user in several groups counts fully toward each one, so summing those rows can exceed the organization total.